A secondary school teacher who runs an after-school electronics club has a small M5Stack device on her desk, still in its wrapping, and she wants it ready before the students arrive. She would rather not work through several preparation steps by hand and wonders whether one command can do them.

If her device is the Code-with-Claude Makers Cardputer, which is an M5Stack Cardputer-Adv, the CWC Makers plugin is made for this job. CWC Makers is listed among the plugins in the Claude marketplace, and its purpose is onboarding that device. The whole onboarding runs from a single command:

```
/maker-setup
```

She installs CWC Makers, plugs in the Cardputer-Adv, and runs `/maker-setup`. That one command fetches the build-with-claude repo by cloning it, flashes the UIFlow firmware, and puts the Claude Buddy app bundle on the device.